**Q: If I add the TrueGradient Planning Analysis plugin, I still need a TrueGradient connector too, right?**

Yes. The marketplace listing for TrueGradient Planning Analysis states that the plugin requires the TrueGradient connector, and that this connector is published in Claude's connector directory. Among the items the plugin includes is a connection named Truegradient, which connects to `mcp-server.truegradient.ai`. The plugin's five skills answer demand, supply and inventory questions from final, approved TrueGradient data only, and the listing presents the connector as a requirement of the plugin, not as an optional extra.